**A very large conversation that replays on every turn**

Some conversations, such as very large ones, might not be storable as a Claude API message thread (beta header `message-threads-2026-08-12`). The sign is a 404 on the continue request that directly follows a fresh create request. The remedy is to drop the `thread` field and send the conversation as an ordinary request. The SDK thread helper otherwise keeps replaying each turn. To make it fall back, create it with `unsupported_request_behavior` set to `continue_unthreaded`.